The only marketer at a young software company has a mixed list for the coming release. He needs one video that explains the idea behind the product, one that shows it in use, one that teaches a task step by step, one that announces the release, and one tall video for phone screens. He wonders whether a single tool can handle all of them.

The Video Creation Skills plugin for Claude names five types of video that it makes, and they line up with his list. Concept explainers cover the idea, product demos show the product in use, tutorials teach the task, and launch clips announce the release. The fifth type is 9:16 reels, where 9:16 is the width-to-height ratio of a vertical video. Claude makes these as branded, narrated videos with word-synced captions.